Various services and tools can be used from the Claude API without being local to the developer's application, because several companies have put up servers that make them available remotely through the MCP protocol. The way in is the Anthropic MCP connector API, and users should take it only to providers they trust. Servers of this kind are called remote MCP servers.